**`project_tag_keys.values.create` in the Python SDK**

`client.beta.organization.apps.project_tag_keys.values.create` adds a value to a project tag key's list through the Claude Enterprise Admin API (beta `ce-project-tags-2026-10-09`, which the SDK sends for you). A tag key is a reporting category such as `cost_code`. Call the method with the tag key's ID when its `allow_any_value` is `false` and your value isn't listed yet.

```python
client = anthropic.Anthropic()

tag_value = client.beta.organization.apps.project_tag_keys.values.create(
    "tkey_011CApj74oBi3YEPAowfXi4W",
    value="CC-4410",
)

print(tag_value.value)
```

It returns a `project_tag_value` object with `project_tag_key_id`, `value`, `created_at` and `archived_at`.